A consultant preparing a valuation needs to know what a client held on a particular day last spring, and nobody remembers whether TRES Finance saved a snapshot that day.

The tres-report-advisor skill in the TRES Finance plugin for Claude Code gives two options. Asset Balances with Time Capsule (`HISTORICAL_BALANCE`) reconstructs balances at any past date without needing a prior commit, and the skill calls it best for most users. Asset Balances - Archives (`ARCHIVED_BALANCES`) pulls from actual commit snapshots and is the choice when the exact data collected at that time is needed.

The difference matters when no commit exists for the target date: Archives has no data then, but Time Capsule does. Since the consultant cannot confirm a snapshot and only needs the holdings, Time Capsule is the one to export.